**Q: How do I let Claude know which of my MCP tools modify things and which only look things up?**

Use annotations, which are hints attached to the tool's definition. Every MCP tool should carry annotations saying whether it changes data, so Claude can decide when to ask the person to confirm. In the MCP Python SDK you set them with `ToolAnnotations`, imported from `mcp.types`:

- `read_only_hint=True` suits a lookup tool such as `find_available_rooms`.
- `read_only_hint=False` tells Claude the tool changes data, so Claude may ask the person to confirm each call.
- `destructive_hint=False` says the tool only adds new data.
- `destructive_hint=True` is for a tool that edits or deletes existing data.

A tool that adds a room booking uses this decorator:

```python
@mcp.tool(
    annotations=ToolAnnotations(
        read_only_hint=False, destructive_hint=False
    ),
)
```